**Leftover string concatenation in migrated Claude code**

Python code written for Claude Opus 4.5 may have built `The answer is (C` by adding the response text to its prefill, the closing `assistant` message. After the request moves to a model without prefill support, that joining step has to go. The first item in `content` might also be a `thinking` block. Filtering the Messages API response on `block.type` finds the answer, which lives in the `text` block:

```python
answer = next(block.text for block in message.content if block.type == "text")
print(answer)  # used as is, with no prefill text added
```